When an HTML email template already exists and needs changes, the Email Template Design – Automations.app plugin in the Claude marketplace has a skill for the job. By the listing's account, approved copy, links, brand and reusable blocks are kept intact during the revision, and the starting point can also be an owned mockup. The skill that handles this is `edit-reusable-email-template`.